A true-crime research assistant condenses weeks of conversation so that work can continue. Its code swaps the old messages for the summary as soon as the call returns with a 200 status. One researcher lost her whole case history when the summary came back with nothing in it.

Compaction on the Claude API replaces earlier messages with a written summary, and safeguards apply to the call that writes it. When they decline, `stop_reason` is `refusal` and there is no summary. With threshold compaction, the response still includes a `compaction` block, but its `content` is `null`. No fallback runs for a declined summary, so another model won't supply one automatically.

The assistant should keep the original messages whenever the summary is declined:

```python
if message["stop_reason"] == "refusal":
    history = original_messages  # no summary was written
```